The values `2026-10-21` and `experimental-claude-tag-2026-10-21` appear as headers in the example curl request that changes a Slack workspace's Claude Tag settings through the Claude API. `2026-10-21` is sent in `anthropic-version`, while `experimental-claude-tag-2026-10-21` is sent in `anthropic-beta`. Both headers are marked optional on the beta Update Slack Workspace endpoint, `POST /v1/organizations/claude_tag/slack_workspaces/{id}`.

```bash
-H 'anthropic-version: 2026-10-21' \
-H 'anthropic-beta: experimental-claude-tag-2026-10-21'
```